A watchdog in a board-game rulebook generator restarts any session that shows no new agent text for a while. It keeps firing while the draft is being checked against the goal the designer set.

In Claude Managed Agents (beta), that goal is an outcome, defined for the agent to work toward with a `user.define_outcome` event. Three span events, the observability markers that wrap activity, track its evaluation:

- `span.outcome_evaluation_start`: evaluation has started.
- `span.outcome_evaluation_ongoing`: a heartbeat during an ongoing evaluation.
- `span.outcome_evaluation_end`: an evaluation cycle has completed.

The watchdog should treat the heartbeat as a sign of life and reset its timer on it. The interface can show "checking draft" between the start and end events. The end event closes one cycle, and a `needs_revision` result on it means another cycle follows.